Drill-down, in the Common Room plugin's manager-report skill, means listing individual actions in place of totals. Claude does it only when asked, or to fetch five rows for 1:1 prep with a rep. The query keeps the same filters as the summary and sets `limit` to 25 at most, because larger pages exceed the response size:

```
metrics: ["actions"]
groupBy: ["action"]
```